`baton-key` is a skill included in the Baton plugin for Claude Code. It walks the user through getting an OpenRouter key and storing it for Baton's review tools, which are `baton_review`, `baton_sift` and `baton_corpus`. According to the plugin's listing, this is done without the key ever entering the conversation.